`note-writer` is the Write-holder in the `market-researcher` managed-agent template from Anthropic's anthropics/financial-services repository, meaning it is the tier that holds the `Write` tool. Its full tool set is `Read`, `Write` and `Edit`. It has no connectors, and it does not touch the untrusted documents, namely third-party reports and issuer materials, that the template isolates in another tier.